**How do I build the Anthropic Python client on AKS with federated credentials?**

*My pod uses Entra Workload Identity. How does the Entra token get into `anthropic.Anthropic` so I can call Claude?*

Pass `WorkloadIdentityCredentials` as `credentials`. Its `identity_token_provider` is a function returning the Entra access token as a string. The other arguments identify your federation rule, organization, service account and workspace:

```python
import os
from pathlib import Path

import anthropic
import requests
from anthropic import WorkloadIdentityCredentials


def fetch_entra_token_via_federation() -> str:
    federated_token = Path(os.environ["AZURE_FEDERATED_TOKEN_FILE"]).read_text()
    response = requests.post(
        f"https://login.microsoftonline.com/{os.environ['AZURE_TENANT_ID']}/oauth2/v2.0/token",
        data={
            "client_id": os.environ["AZURE_CLIENT_ID"],
            "grant_type": "client_credentials",
            "scope": "api://<APP_ID>/.default",
            "client_assertion_type": "urn:ietf:params:oauth:client-assertion-type:jwt-bearer",
            "client_assertion": federated_token,
        },
        timeout=5,
    )
    response.raise_for_status()
    return response.json()["access_token"]


client = anthropic.Anthropic(
    credentials=WorkloadIdentityCredentials(
        identity_token_provider=fetch_entra_token_via_federation,
        federation_rule_id=os.environ["ANTHROPIC_FEDERATION_RULE_ID"],
        organization_id=os.environ["ANTHROPIC_ORGANIZATION_ID"],
        service_account_id=os.environ["ANTHROPIC_SERVICE_ACCOUNT_ID"],
        workspace_id=os.environ.get("ANTHROPIC_WORKSPACE_ID"),
    ),
)

message = client.messages.create(
    model="claude-opus-5-6",
    max_tokens=1024,
    messages=[{"role": "user", "content": "Hello from Azure"}],
)
```

`<APP_ID>` is your Claude API audience app registration's client ID. The SDK exchanges and refreshes tokens, so `client.messages.create(...)` works as usual.